Adaptive thinking is what Claude Haiku 5.5 runs when a Messages API request has no `thinking` parameter, and it can be requested explicitly with `{"type": "adaptive"}`. It takes over from the budgeted form used with earlier Haiku models, `{"type": "enabled", "budget_tokens": N}`, which returns a 400 error on Claude Haiku 5.5. A converted request looks like this:

```json
{
  "model": "claude-haiku-5-5",
  "max_tokens": 16000,
  "thinking": { "type": "adaptive" },
  "messages": [{ "role": "user", "content": "..." }]
}
```